The `default` alias in Claude Code, which reverts to the runtime default model for your account, changed in v2.1.354. Wherever it had resolved to Sonnet 5.5, such as on Microsoft Foundry, it moved to Sonnet 5.6. An Opus default moved to Opus 5.6 under two conditions: the account could use Opus 5.6, and the provider was one where the `opus` alias resolved to Opus 5.6.